Elena, a DevOps engineer, has a Claude Code plugin that runs a shell script and saves a config file. During automated testing, Claude reads the project without trouble but is denied as soon as it tries to run a command or write anything.

That is the default behavior of `claude plugin eval`, the Claude Code command (v2.1.269 or later) that runs a plugin against test cases and scores the results. In these runs, built-in tools beyond the read-only set need an explicit grant from the person running the suite. Elena names the tools her cases need with `--allow-tools`:

```bash
claude plugin eval . --allow-tools Bash Write
```

If runs are still refused after she grants Bash, the per-run progress line cuts the error short. The full text is in the summary table's `NOTES` column, or in the run's `error` field under `--json`.